**Q: If I ask Claude with the Zoom plugin to design an RTMS integration, will it sketch it as a client-side SDK for my web page?**

The plugin's instructions point the other way. Its `zoom-rtms` skill tells Claude to treat Zoom Realtime Media Streams (RTMS) as a backend service for receiving and processing media streams, and it states, "Do not model RTMS as a frontend-only SDK." In that design the backend has three jobs. It ingests audio, video, screen share, chat and transcript. It runs AI or analytics on that data. It then persists or forwards the data. A frontend is an optional addition that consumes what the backend has processed.